**Is there a way to get my Wispr Flow stuff into Claude without exporting it?**

Yes. Wispr Flow has a listing in the Claude marketplace at claude.com/marketplace/plugins/wispr-flow, with an "Add to Claude" button. The listing describes it as an integration that makes your Wispr Flow meetings, notes and tasks available to Claude as native context, and its tagline reads: "Your meetings, notes, and tasks from Wispr Flow — now native context for Claude." After you connect it, you ask Claude about what you captured in Wispr Flow and Claude works from that material directly.